In July 2025, a graduate student without a paid Claude plan wanted to link Claude to Notion, where she kept her thesis outline, and asked whether her account allowed it. It did not. At its July 14, 2025 launch, Anthropic's Claude connectors directory, the catalog of tools that link to Claude, had three availability rules. The directory itself was available to all Claude users on web and desktop, so she could browse it. Local desktop extensions, for applications such as Figma, Socket, and Prisma, were available through the Claude Desktop app. Connectors to remote apps and services were available to paid plan users only. Notion was one of the remote services, so connecting it required a paid plan.